A theater's production manager likes the idea of an assistant that keeps working while she is in rehearsal, but one thought bothers her. What stops it from going further than she asked and taking some step she never requested?

In Claude Duet, the Anthropic app where Claude works as a proactive agent, actions are approved by Anthropic's auto mode classifier. Anthropic describes this classifier as the same safeguard that protects Claude and Claude Code from taking steps the user didn't ask for, so Claude Duet shares a protection used in those products. It sits alongside the app's design of checking with the user before important actions, like sending an email or making a purchase, though Anthropic notes that Claude Duet won't always ask first, for example when it runs a task the user has scheduled.